An email from the IT department at Noor's insurance company says that a new Claude add-on for claims staff has been distributed through the company's marketplace. The email doesn't say where to pick it up, and Noor, a claims adjuster, is about to file a help ticket.

The add-on is a plugin, and Noor can find it herself. In Claude, the Discover tab in Customize > Plugins shows available plugins, including any that her organization has distributed through a marketplace. She clicks "Customize" or "Plugins" in the left sidebar of Claude or Claude Desktop, goes to the Plugins tab, and opens Discover.

A plugin that a colleague shared with her directly would be elsewhere, under "Shared with you" in Customize > Plugins.